Empty `thinking_delta` text in a Claude Messages API stream can simply reflect the model's default. On Claude 4.7 and later models and on Claude Mythos Preview, the thinking display setting defaults to `"omitted"`, so no summary of the reasoning is sent. A developer who wants that summary from one of these models changes the setting in the request by adding `display: "summarized"` to the `thinking` parameter.